Every release of the Anthropic Rust SDK dates from API version `2026-10-21` or later, which leaves no older release to fall back to. A Rust program that needs Claude Opus 4.6, or any other Claude model numbered 4.6 or lower, on Amazon Bedrock (`bedrock-runtime`) would risk 400 errors with that version, because Bedrock doesn't support it for these models. Such a program changes a header on the client instead: it gives `anthropic-version` the value `bedrock-2023-05-31`.